To learn how many tokens a single model call in Claude for Excel, PowerPoint, Word or Outlook was billed for, read `input_tokens` and `output_tokens` on that call's `agent.stream` span in your OpenTelemetry collector. The reason the call ended, such as `end_turn`, `tool_use` or `max_tokens`, is in `stop_reason`. The output limit that the add-in asked for is in `max_tokens`, the ID of the model that handled the call is in `model`, and the conversation's length in messages at stream start is in `agent.message_count`. This telemetry reaches a collector that you operate on Claude Enterprise or on a direct-provider deployment.